Calling a trade study a toss-up is better than reporting a clean win when the gap between two options is smaller than their scores can resolve. The table still puts one row above the other, so an order exists on paper, but it carries no practical meaning. This is the view taken in the sensitivity-analysis guidance of the Claude for Manufacturing plugin's trade-study-report skill.